Enabling programmatic analytics for a Claude Enterprise organization is a job reserved for the primary owner, who works through these steps in claude.ai:

1. Open claude.ai/admin-settings/api-access, the API settings page, reached through **API** under **Organization settings**.
2. Switch on the **Analytics API** toggle.
3. Under **Keys**, click **Create key** and give it a name.
4. Choose the `read:analytics` scope, then click **Create**.
5. Copy the secret that appears and save it in a secrets manager.

That secret is the Analytics API key used to call the Claude Enterprise Analytics API.